Priya runs a small team that sorts customer emails with a single prompt. Twice now she has picked a model by reading public comparison charts, and both times the results on her own emails surprised her. The charts could not have predicted them, because no published model comparison has seen her prompt.

What she lacks is an eval, the subject of the Claude Academy course "Introduction to Evals". The course defines an eval as a test on your own cases that gives you a number to decide from. For Priya, the cases are her real emails and the categories she expects for them. The result is a figure about her prompt on her inputs, which she can use to make the choice. The course covers prompts like hers that run as a single call to the Messages API.